**Browsers need a reachable sign-in page for tunneled connectors**

Members sign in from their own browsers, so a redirect to a tunnel address that never loads blocks them from connecting an MCP tunnel connector in Claude Enterprise. Give them a URL they can open. Choose how Claude finds the OAuth endpoints and provide the URL with that method; under a Tunnel OAuth configuration, it goes in **Authorization endpoint**.